# One day or a date range? Choosing parameters for Get Chat Project Usage

Get Chat Project Usage (`GET /v1/organizations/analytics/apps/chat/projects`) is a beta Claude API endpoint for Claude Enterprise organizations, called with a `read:analytics` key. It covers time in two ways, and a request picks one: send `date` or send `starting_date`, never both. All dates are UTC in YYYY-MM-DD format, and neither of these two parameters can be earlier than 2026-01-01.

**Choose `date` when the question concerns a single day.** A chart with one point per day is built from one `date` value per day.

**Choose `starting_date` when the question concerns a period.** This turns on rollup mode, in which each entity, such as a project, gets one row aggregated over the whole range. The start day is included. Counters that can be added are summed across the days, but a distinct count is never summed where that could count something twice.

**Prefer rollup mode for unique users.** Over a range, `distinct_user_count` is recomputed as an exact distinct count for the window. Adding daily values yourself would count a person once for every day they were active. Be ready for `distinct_conversation_count` to be null on aggregated rows where a distinct count cannot be computed.

**Add `ending_date` to close the range.** It is valid only alongside `starting_date`, and it is exclusive: `starting_date=2026-03-01&ending_date=2026-04-01` covers March and nothing of April. It can be at most today and at most 366 days after the start.

**Leave `ending_date` out to run up to today.** The default is fixed once, when the first page is served, and the same value is reused for the remaining pages of that sequence.